A video-localization studio has a dashboard with one row for each piece of agent work in progress. After a session hit its spending cap, a producer raised the cap, and most rows should now turn green, but the developer needs a signal for which ones really restarted. Claude Managed Agents (beta) provides one. A session pauses with `stop_reason.type` of `budget_reached` when its tracked list cost reaches its budget. Once the budget is removed or changed to a value above the consumed list cost, the paused work resumes automatically, and the session emits a `workflow_run.status_running` event for each workflow run that the budget paused.

The dashboard can listen on the session's event stream and flip a row when its event arrives. One case is different: a run that an interrupt paused stays paused. If the producer had interrupted a subtitle run earlier, raising the budget leaves that run paused.